An operations volunteer at a community theater starts the ticket-sales recap agent by hand whenever she remembers to. She wants it to recur, and to keep using the agent version she tested.

A deployment in Claude Managed Agents (beta, header `anthropic-beta: managed-agents-2026-04-01`) fires sessions on a schedule. The CreateDeployment request requires `agent` and `environment_id`. Because `agent` accepts the same shapes as on CreateSession, she can pass a string ID, a versioned object or the `agent_with_overrides` form. The request also takes `name`, `async_tools`, `initial_events` and `schedule`:

```json
{
  "name": "Ticket recap",
  "agent": { "type": "agent", "id": "agent_abc123", "version": 4 },
  "environment_id": "env_abc123",
  "async_tools": { "type": "enabled" },
  "initial_events": [
    { "type": "user.message", "content": [{ "type": "text", "text": "Recap this week's ticket sales." }] }
  ],
  "schedule": { "type": "cron", "expression": "0 20 * * 5", "timezone": "America/New_York" }
}
```

Python and TypeScript send it with `client.beta.deployments.create`.